To stop Slack members from changing how Claude Tag is set up across many channels at once, choose `Block` for `Channel member edits` on the workspace's page or the organization-level Slack page. Members in all channels below that scope then see a read-only `Configure` page, and anyone who asks Claude Tag in Slack to switch `How Claude participates` gets a refusal. The lock doesn't bind everyone. On Enterprise, a person to whom an Owner or a Claude Tag admin has delegated a channel's setup, called a channel manager, keeps the ability to change that channel's instructions, default model, and participation setting.